Terse one: "Go tool runner. Is there a special 'denied' status or type to return when a user rejects a call?"

An ordinary Go error does the job. In the Go SDK's tool runner (beta) for the Claude API, the handler's approval gate returns an error before the work starts:

```go
return anthropic.BetaToolResultBlockParamContentUnion{}, fmt.Errorf("denied by the user: %s", input.To)
```

That error goes back to Claude as a `tool_result` with `is_error: true`. Because the handler exited at the gate, the work behind it, such as sending an email to `input.To`, never runs. Keep `MaxIterations` set on the runner's loop so that it stays bounded. The gate must also be safe to call in parallel, because handlers for one turn run concurrently.